The Claude Console is Anthropic's development environment for observing and managing agents with Claude, and customers of Claude Models on Google Cloud (Anthropic managed) get access to it. Its tools let them write prompts and configure agents, run those agents on hosted environments, monitor usage and costs, and manage access and security per workspace.